The beta per-message effort option lets a Claude API caller change effort within a message of a cached conversation, which keeps the prompt cache. Altering the top-level `effort` invalidates the cache instead. On a cached conversation of about 100,000 tokens, tested on Claude Fable 5.1, Claude Opus 5.5 and Claude Sonnet 5.5, Anthropic found the top-level change cost 20 to 40 times the in-message change, up to $1.02 USD compared with up to $0.026 USD. Check which models support the option before using it.